**Legora and Claude in stages: evaluation, platform, development, outlook**

Anthropic's customer story about the legal technology company Legora can be followed as four stages of a growing collaboration.

**Stage 1: Evaluation.** Legora maintains a proprietary large legal evaluation set. Across its big complex tasks, Claude Sonnet 4 scored 18% higher, Anthropic reports. The largest share of the gain came from staying consistent over large tasks and documents and from following complex instructions accurately.

**Stage 2: Platform integration.** Legora uses Claude throughout its product for lawyers. Assistant tools, document review and intelligent workflows are all powered by it, and flexible agentic workflows are available across the entire legal platform.

**Stage 3: Software development.** The collaboration with Anthropic expanded past the customer-facing product. Legora now also uses Claude Code to speed up its development work. CEO Max Junestrand explained the reasoning behind continued change: "Technology doesn't stand still—you have to stay at the forefront of innovation to deliver the best services to clients."

**Stage 4: Outlook.** Looking ahead, Legora sees AI transforming legal practice with humans at the center. Junestrand said the company strongly believes that humans working alongside AI will outperform even the very best AI tools on their own, and will also outperform humans who work without AI. In his view, AI is becoming fundamental to how legal work gets done, and he expects it to reshape the way law firms and in-house teams operate. Anthropic's story identifies this human-plus-AI philosophy as what drives Legora's expanding work with Anthropic.